**`anthropic-version` and `anthropic-beta` headers for Bedrock thread events**

`anthropic-version` and `anthropic-beta` are the optional headers accepted by List Session Thread Events, the beta Claude Managed Agents endpoint on Amazon Bedrock. `anthropic-version` is a string, and `anthropic-beta` is an array of AnthropicBeta values. Anthropic's example curl request sends both, with these values:

```bash
-H 'anthropic-version: 2026-10-21' \
-H 'anthropic-beta: managed-agents-2026-04-01'
```